Amara resumes yesterday's research session in her TypeScript Agent SDK tool and finds background jobs being closed that never reported an ending. She wants to know which were subagents and which were shell commands before starting any again.

When the resumed transcript has no record of a task's end, the `SDKTaskNotificationMessage` for that task carries `reason: "unfinished_at_resume"`, and its `status` is `"stopped"` or `"failed"`. This value requires Agent SDK v0.3.337 or later. With this reason, `task_type` identifies the kind of work: `"local_agent"` for a subagent, `"local_workflow"` for a workflow, and no value at all for a Bash command or Monitor watch.

```typescript
function describeLeftover(message: SDKTaskNotificationMessage) {
  if (message.reason !== "unfinished_at_resume") return;
  console.log(message.task_type ?? "Bash command or Monitor watch", message.status);
}
```

A missing `task_type` does not distinguish Bash commands from Monitor watches.